An event caterer wants to know if his quoting app can be reached through an automation service, but that service's usual link to Claude isn't responding today. The build-connector skill in Anthropic's Small Business plugin has a fallback for when the Zapier MCP isn't installed or isn't reachable. Claude checks Zapier's public app directory directly with WebFetch:

```
zapier.com/apps/<product-slug>/integrations.md
```

This is the markdown mirror, not the HTML page, and it shows whether the app is listed and what it integrates with. The skill treats the result as lower-confidence than the MCP path, because it confirms that the app exists on Zapier but not which specific trigger or action is available. That detail is to be confirmed once the MCP connection is available.